**Do my bootstrap headers go anywhere besides the config fetch? We host a plugin marketplace on the same server.**

They can reach that marketplace too. In Claude Desktop on third-party (3P) deployments, the headers from `bootstrapHeaders` and from the `bootstrapHeadersHelper` script accompany the fetch to the bootstrap server, the endpoint that returns per-user configuration. The same headers are also sent to a plugin marketplace when two conditions hold: the marketplace is on the bootstrap server's own origin, and its entry in `allowedPluginMarketplaces` sets this value:

```
credentialKind: "inferenceCredential"
```

Because your marketplace shares a server with the bootstrap endpoint, check its origin and its `credentialKind` to see whether it receives those headers.